A weather-station hobby network runs its back end on PHP 8. Volunteers submit notes such as "14.2 degrees, 3 gusts, no frost," and the developer has been hand-writing a JSON Schema file that drifts out of step with the PHP class storing each reading.

With structured outputs (Claude answering in JSON that follows a schema), the Claude PHP SDK derives the schema from native PHP 8 property types, so the class becomes the only definition:

```php
use Anthropic\Lib\Concerns\StructuredOutputModelTrait;
use Anthropic\Lib\Contracts\StructuredOutputModel;

class Reading implements StructuredOutputModel
{
    use StructuredOutputModelTrait;

    public string $station;
    public float $temperature;
    public int $gustCount;
    public bool $frost;
}
```

Here `$station` maps to `"string"`, `$temperature` to `"number"`, `$gustCount` to `"integer"` and `$frost` to `"boolean"`. Choose `float` wherever decimals can appear, since `int` declares an integer. None of these four properties is nullable, so all are required. Supported models include `claude-haiku-5-5`.